**I assumed MCP icons have to be hosted at a URL somewhere. I don't really want to set up image hosting just for a logo. Is there another way?**

Hosting isn't necessary. In the Model Context Protocol specification (2026-07-28), the required `src` field of an `Icon` object accepts two kinds of URI. One is an HTTP/HTTPS URL that points to an image file. The other is a data URI carrying base64-encoded image data, which embeds your logo directly in the metadata. If you do host the file later, serve it over HTTPS: for security, consumers of icon metadata must make sure an icon URI is either HTTPS or `data:`, so a plain `http:` address doesn't pass that check.